The operations dashboard for a warehouse inventory assistant groups conversations by the agent that they came from. Some sessions start with a swapped model or a cleared system prompt, and the developer keeps a side table that maps each customized session to its original agent.

In Claude Managed Agents, the response to session creation already holds that link. An agent is a stored, versioned configuration; the `agent_with_overrides` form replaces some of its fields for a single session. The response's `agent` object shows the configuration after the overrides, yet its `id` and `version` still identify the base agent.

Using the Python SDK's beta client:

```python
session = client.beta.sessions.create(
    agent={"type": "agent_with_overrides", "id": agent.id, "system": None},
    environment_id=environment_id,
)
```

Here the returned `agent` object has the system prompt cleared, and its `id` and `version` point to the stored agent. The dashboard can group on those two fields and drop the side table.